Naming a Skill in a Claude Messages API request is not enough by itself, since the Skill needs somewhere to run. That place is the code execution environment, supplied by the code execution tool, on which Agent Skills (folders of instructions, scripts, and resources) depend. Pick a model with support for the tool and declare it in the `tools` array, as this Python SDK call does:

```python
client = anthropic.Anthropic()

response = client.messages.create(
    model="claude-opus-5-6",
    max_tokens=4096,
    container={"skills": [{"type": "anthropic", "skill_id": "docx"}]},
    messages=[{"role": "user", "content": "Write a project status report"}],
    tools=[{"type": "code_execution_20250825", "name": "code_execution"}],
)
```